Every time a restaurant chain's ordering assistant gains another external tool server, someone has to copy that server's domain into a list of permitted destinations, and the list keeps falling behind. Claude Managed Agents has a switch that removes the chore. In an environment (the reusable container template) with deny-by-default `limited` networking, `allow_mcp_servers` permits the MCP server endpoints configured on the agent without listing them in `allowed_hosts`:

```json
{
  "networking": {
    "type": "limited",
    "allow_mcp_servers": true
  }
}
```

The field is optional and defaults to `false`, so it has to be set explicitly. With the default in place, each MCP server domain must appear in `allowed_hosts`, or creating a session for an agent that declares those servers fails with a 400. The switch covers the agent's MCP endpoints and adds no hosts for `web_search` or `web_fetch`.